Claude-powered artifacts are started from inside the Claude app. Per Anthropic's July 25, 2025 article, a user first enables the interactive capability, then describes what they want to create, and Claude writes the code. As the two work together, Claude can debug and improve its own code based on the user's feedback. The result is an artifact that calls Claude through an API.